**Our whole stack runs on AWS. Can we put our Claude Startups credits toward Claude usage there?**

No. Credits from Claude Startups, Anthropic's program for early-stage founders, apply only to the first-party Claude API through Claude Console. Anthropic states that they can't be used on AWS, Google Cloud, Azure, or other third-party platforms. To spend the credits, a startup has to use the first-party Claude API through Claude Console, and Claude usage that goes through AWS falls outside what the credits cover. The same limit holds for a team on Google Cloud or Azure.